Rafael, a freelance web developer, keeps several checkouts of one repository and loses track of whether his terminal is in the main one or a secondary one. He also wants the information line in Claude Code to update on a timer.

That line is the status line, produced by a command that receives JSON input from Claude Code. The changelog entries for versions 2.1.97 and 2.1.98 both list a new field in that input, `workspace.git_worktree`. It is set whenever the current directory is inside a linked git worktree, meaning an additional working directory attached to the same repository. Rafael's command can check the field and display a marker when it is present. For the timer, version 2.1.97 added the `refreshInterval` status line setting, which re-runs the status line command every N seconds.